# How to get the Claude Agent SDK Hello World example running (TypeScript)

The Hello World demo in the `anthropics/claude-agent-sdk-demos` repository is a small TypeScript program that builds an autonomous agent with the Claude Agent SDK. These steps take it from an empty folder to a first run.

**1. Install the packages.** One command brings in the SDK and the other dependencies that the demo uses.

```bash
npm install @anthropic-ai/claude-agent-sdk typescript @types/node tsx zod
```

**2. Provide your Anthropic API key** as an environment variable.

```bash
export ANTHROPIC_API_KEY="your-api-key"
```

**3. Create the folders.**

```bash
mkdir -p agent/custom_scripts
```

The agent works inside `agent`. The subfolder `custom_scripts` is the one location where it may write JavaScript or TypeScript files, and a hook (a function that intercepts tool use) in the demo enforces that rule. Do this step before the first run. The `cwd` option names the agent's working directory, and the directory has to exist already. A missing one shows up as "ENOENT" errors on spawn, which `mkdir -p agent` clears.

**4. Know the shape of the program.** The SDK's entry point is `query()`. You pass it a prompt and an options object, and you get back an async iterable of messages to loop over.

```typescript
import { query } from '@anthropic-ai/claude-agent-sdk';

const q = query({
  prompt: 'Your prompt here',
  options: { /* configuration */ }
});

for await (const message of q) {
  // Process messages
}
```

**5. Run it.**

```bash
npx tsx hello-world.ts
```

Should the run stop with "Failed to spawn Claude Code process: spawn node ENOENT", set the `executable` option to `node`:

```typescript
options: {
  executable: "node",
  // ... other options
}
```